Why is a WordPress page failing to bring in subscribers, demo bookings or quote requests? One skill answers by auditing an exact public URL, whether for a service, a SaaS product or a publisher, and ranking the conversion friction it finds from page evidence. Its name is `wordpress-lead-generation-audit`, and it comes with the WordPress Lead Generation & CRO - Automations.app plugin listed in the Claude marketplace.